A URL pattern of `/file/manual?fn=<slug>.pdf` serves per-section policy PDFs for 26 manual communities in one state, where downloads attempted with the curl command-line client fail with HTTP 403 and pharmacy is carved out to a program called Medi-Cal Rx. These notes come from `state-policy/STATES.md`, the fraud-detection skill's state Medicaid policy checklist in Anthropic's anthropics/healthcare repository, and they describe California's Medi-Cal manuals.